**Q: We already use group access tokens for automation. Will Claude Tag accept one for GitLab, or does it have to be a personal access token?**

It will accept one. GitLab group access tokens and project access tokens both work in the same token field of the Claude Tag GitLab connector. They come with two limits: each is scoped to its single group or project, and its activity appears under a bot name that GitLab generates. A dedicated service account with a personal access token is the recommended approach. One such token covers every group you add the account to, and you choose the name that appears on comments and issues.